A fitness-wearable company is merging two internal tools. The old one answers Anthropic's flagged-message reports by saving a file to cloud storage, the new one answers over HTTP, and during the cutover both are switched on.

Both methods are valid under Enterprise Frontier Safeguards (beta), where each report is a Safety Case. You can write a response file to the bucket that holds your Safety Cases, or send one request to the Safety Cases API, which is in beta and available on select platforms.

Running both for the same Safety Case is the mistake. Anthropic counts the first response, and a response closes the case, so nothing can be changed or added afterward. If the old tool writes `no_violation` before the new one sends `violation`, the first answer stands. The developer should route each Safety Case to exactly one tool during the cutover.